A theater company's box-office team runs its own tool server for seat maps and wants a rebooking agent to call it. Spotting a switch whose name mentions such servers, the developer reaches for it first.

The recommended route in a Claude Managed Agents (beta) cloud environment with `limited` networking leaves that switch alone. Keep `allow_mcp_servers` (Java: `allowMcpServers`; PHP: `allowMCPServers`; C#: `AllowMcpServers`; Go: `AllowMCPServers`) off, which is its default, and add the host of each MCP server you operate or trust to `allowed_hosts`. In Python:

```python
"networking": {
    "type": "limited",
    "allowed_hosts": ["seats.example.com"],
},
```

Managed Agents makes its MCP connections from Anthropic's servers. Even so, listing the host has a side effect: `seats.example.com` is now open to code in the sandbox too, so the team should list it only if it accepts that access. Defaults can differ on Amazon Bedrock.